A finance analyst at a retailer is charting when colleagues came into the company's Anthropic organization. He found one date on every member record and labeled his chart axis "joined". Then he noticed that the dates in his export do not always run in order.

The date means something else. In the response of the Claude Compliance API's List organization users endpoint, `GET /v1/compliance/organizations/{org_uuid}/users`, the `created_at` field is the user account creation timestamp, given in date-time format such as `2025-03-12T18:22:41.123456Z`. The `data` array, meanwhile, is sorted by organization join date ascending. One describes when the account was made, and the other describes when the person joined this organization.

He should relabel the axis "account created". The position of a member in the list shows joining order, and the member object's fields include no join date.